Sending the beta on one call doesn't carry over to the next: every Claude Messages API request that wants streamed status lines during thinking has to include it again, or `display: "titles"` comes back as a 400 error. In the Python SDK, the two arguments to `client.beta.messages.stream` go together:

```python
betas=["thinking-display-titles-2026-12-01"],
thinking={"type": "adaptive", "display": "titles"},
```

The beta feature that this pair turns on is thinking titles. Zero data retention eligibility covers it, although Covered Models are subject to restrictions.